**Short list of caching concerns for computer use, please**

*I'm writing onboarding notes for teammates who will build on Claude's computer use tool with prompt caching enabled. What belongs in them?*

Two items belong there. First, screenshots: their presence affects the messages cache, and toggling images between present and absent invalidates that level. Second, marker placement: `cache_control` goes on the computer use toolset entry itself. A member's `configs` entry does not accept it, since the toolset's members load together as one definition.

If your teammates use batch actions, add a footnote. Markers on a turn's member `tool_use` or `tool_result` blocks are accepted and take effect at the end of the batch, acting as one breakpoint. Each still counts toward the limit of four per request, so use at most one in any turn.